If Claude finds tools for two CRMs while preparing a brief with the estate-and-tax-brief skill, only the overlapping read is held back; the rest are dispatched in the first message. Claude runs a name search in one CRM, returning no notes, tasks or plan data, asks the advisor a single time which system is the book of record, and sends the read only there. Step 8 later writes to that same CRM. The sequence also holds for any other doubly served read except Step 4's titling cross-check. Anthropic's Claude for Financial Advisors plugin calls it the Ask-Once, Then Route Convention.